**Worked Example: One Test Case Through a Claude Eval**

The Claude Academy course "Claude with Amazon Bedrock" describes prompt evaluation as a sequence: take a test case from a dataset, combine it with a prompt template, send it to Claude, and score the output with a grader. This example traces one case through the course's Python code.

The run begins by reading the test cases from `dataset.json` and passing them to `run_eval`, the function that processes the whole dataset:

```python
with open("dataset.json", "r") as f:
    dataset = json.load(f)

results = run_eval(dataset)
```

Suppose one of the loaded test cases has "What's 2+2?" as its `task` value. When its turn comes, it reaches `run_prompt`, which relies on two helper functions from the course, `add_user_message` and `chat`:

```python
def run_prompt(test_case):
    prompt = f"""
Please solve the following task:

{test_case["task"]}
"""
    messages = []
    add_user_message(messages, prompt)
    output = chat(messages)
    return output
```

The f-string performs the merge, so the text for this case reads:

```
Please solve the following task:

What's 2+2?
```

That text is added to the empty `messages` list as a user message, `chat` sends the list to Claude, and the reply is returned as `output`. A reply to this question might be "2 + 2 = 4".

Grading is the final stage, in which a grader evaluates the output and the case receives a score. The same path then repeats for the remaining test cases, and `results` ends up holding one entry for each of them.